**Q: `sendVideoFrame` arguments in the Zoom Windows raw video example? And what's the trailing 0?**

The trailing `0` is rotation. The Send Raw Video example in the Zoom plugin (Anthropic's knowledge-work-plugins repository) calls `sendVideoFrame` on `m_sender`, its `IZoomVideoSDKVideoSender` pointer. It passes the Y, U and V buffers of an I420 frame, then the width, the height, the size of the Y plane (`ySize`), and finally the rotation. The call returns a `ZoomVideoSDKErrors` value, which the example compares with `ZoomVideoSDKErrors_Success` and prints when it differs:

```cpp
ZoomVideoSDKErrors err = m_sender->sendVideoFrame(
    yBuffer,
    uBuffer,
    vBuffer,
    m_width,
    m_height,
    ySize,
    0  // rotation
);

if (err != ZoomVideoSDKErrors_Success) {
    std::cout << "sendVideoFrame error: " << err << std::endl;
}
```